**`enforceAvailableModels` in Claude Code**

`enforceAvailableModels: true` extends the `availableModels` allowlist to Claude Code's Default option, the choice that otherwise resolves to the account's runtime default model. It belongs in managed settings, next to a non-empty `availableModels` list. Both keys should be deployed together in the highest-ranked managed source that the organization delivers. Claude apps gateway sessions are an exception and follow a separate procedure. This example enforces a list of Sonnet and Haiku models:

```json
{
  "availableModels": ["sonnet", "haiku"],
  "enforceAvailableModels": true
}
```